Marcus, an infrastructure administrator, is preparing a dev container where Claude Code will run long tasks unattended with `--dangerously-skip-permissions`. He dislikes that such a session can reach anything the container's network policy allows, and he wonders whether Claude Code needs the open internet at all.

The container's outbound traffic, called network egress, can be limited to only the domains Claude Code needs. Those are the inference and authentication domains, covered under Claude Code's network access requirements. Telemetry and error reporting connections are optional and can be disabled, for example by setting `CLAUDE_CODE_DISABLE_NONESSENTIAL_TRAFFIC` to `1` in `containerEnv`, though that also makes Remote Control unavailable.

Egress limits narrow what a bypassed session can reach. Marcus should still use only trusted repositories, because with that flag a dev container does not prevent a malicious project from exfiltrating anything accessible inside it.